**Q: I'm new to this. How does the agent search inside files, and can the search be narrowed to certain files?**

The Python Agent SDK uses the `Grep` tool for that. Only `pattern`, a regular expression, is required. Three optional inputs narrow the scope: `path` is the file or directory to search in, `glob` is a glob pattern that filters files, and `type` is the file type to search. `output_mode` picks the form of the results and accepts `"content"`, `"files_with_matches"` or `"count"`. Setting `multiline` to True enables multiline mode.

```python
{
    "pattern": "def handle_\\w+",
    "path": "/home/dev/project",
    "glob": "*.py",
    "output_mode": "content",
}
```